Assigning a cost code to a particular Claude project doesn't require an Owner role, only "Can edit" access to the project. The editor opens the project, chooses one of the organization's tags, and either picks a value or enters one. The control for this is "Add tag" under Tags, part of the project tags beta on Claude Enterprise plans. Whatever gets entered is visible to all users in the organization, which is why sensitive details should be left out.